Reading through her team's GitHub automation, a new engineering manager, Ingrid, asks why the review bot would hold line comments back until the end of a run when it could post them straight away. The delay looks to her like an unnecessary step.

Claude Code Action does this on purpose: it prevents test comments written by subagents from reaching pull requests. The mechanism applies to calls to `mcp__github_inline_comment__create_inline_comment` that omit `confirmed: true`. Those unconfirmed comments are buffered during the session and classified once it ends, so that real review comments post and test or probe comments are filtered out.

Ingrid should also know the cost of the design. Buffered comments are not posted if the run is cancelled, times out or crashes first. A call that passes `confirmed: true` posts immediately.